**Validation of `model.inference_geo` pins in multiagent sessions**

`model.inference_geo`, the inference geography pin in Claude Managed Agents (beta), is validated across a coordinator agent and its roster, the list of agents it delegates to. If the pins are neither all equal nor all unset, the API returns a 400 validation error. The check runs at two moments: when the agent is saved, and when a `model` override supplied at session creation changes any of the pins. A roster that passed at save time can therefore still be rejected when a session is created with such an override.